**Q: I've always labeled choices in my MCP elicitation forms with `enum` plus `enumNames`. That's still the standard way, right?**

It's the legacy way. In MCP specification 2026-07-28, that shape is `LegacyTitledEnumSchema`, used in forms requested through `elicitation/create`. It requires `type: "string"` and an `enum` string array, with optional `enumNames`, `title`, `description` and `default`. The interface will be removed in a future version, and `enumNames`, which supplies display names for the values, is non-standard under JSON Schema 2020-12.

Switch to `TitledSingleSelectEnumSchema`, where each `oneOf` entry pairs a value with its label:

```json
{
  "type": "string",
  "title": "Color Selection",
  "oneOf": [
    { "const": "#FF0000", "title": "Red" }
  ]
}
```